The Contact Center inventory in the Zoom plugin for Claude, the file `contact-center.md`, includes a coverage table for the Zoom Contact Center API. It counts 278 endpoint operations, 157 path templates and 25 tags. An operation is one HTTP method on one path, so a single path template can carry several of them: `/contact_center/address_books`, for instance, has both a GET and a POST operation. Tags are the headings that group the operations.